**Q: A friend told me the Lookout plugin on the Claude marketplace gives its review when you ask it to "take a look" at something. Is that right?**

Yes. The marketplace listing for What If the Lookout Built This, a plugin by Lex from SigmaStudioz, says it gives a plain-verdict review "when asked to have the Lookout take a look." The review is therefore tied to that request from the user. The listing names one other aim alongside the review: finding the early-warning signal before the damage lands, meaning a sign of trouble that appears while there is still time to act. Both claims are the listing's own description of the plugin.